Yuki volunteers for a community garden and wants its web pages, generated through the Claude API, to feel green, warm and a little futuristic. Typing "make it eco" is as far as her vocabulary for the look goes.

The Claude Cookbook guide "Prompting for frontend aesthetics" (October 21, 2025) has a ready example: a Solarpunk theme-constraint prompt. A theme-constraint prompt fixes one aesthetic so that theming stays consistent across generations. This one spells out palette, shapes, textures, mood and type:

```python
SOLARPUNK_THEME_PROMPT = """
<always_use_solarpunk_theme>
Always design with Solarpunk aesthetic:
- Warm, optimistic color palettes (greens, golds, earth tones)
- Organic shapes mixed with technical elements
- Nature-inspired patterns and textures
- Bright, hopeful atmosphere
- Retro-futuristic typography
</always_use_solarpunk_theme>
"""
```

Yuki appends the string to her base system prompt after a blank line. The guide's Python SDK notebook applies it with `claude-sonnet-5-5` to a renewable energy monitoring dashboard.